**Reaching a newer model from an older Java build**

Jun maintains a scheduling engine for a hospital cafeteria, written in Java and pinned to version 0.3.0 of Anthropic's client library. His manager wants to try Claude 3.7 and let it reason before it answers, but Jun finds nothing for either in his pinned version.

The release he needs is Anthropic Java SDK 0.4.0, dated 2025-02-24. That version added Claude 3.7 and support for thinking, the API feature for the model's reasoning. It came three days after 0.3.0 and listed no breaking changes.

Jun raises the dependency to 0.4.0 to get both. If he jumps further, he must account for breaking changes along the way: 0.6.0 (2025-03-05) refactored the multipart form-data implementation, and 0.8.0 (2025-03-13) moved classes into subpackages and shortened names.